**If a dev on my team calls a stateful Claude feature by accident, does that void Legacy ZDR for everything, or does the API stop them first?**

Usually neither happens. Under Legacy zero data retention (Legacy ZDR), nothing blocks a request to a feature marked "No" unless Anthropic's feature eligibility table says otherwise. Message threads are one listed case: some requests with `thread` return a `400` `thread_unsupported_request` error.

When the call succeeds, you step outside Legacy ZDR for that specific data, which is then retained under the feature's documented policy:

- Batch API: stores your jobs, with 29-day retention.
- Files API: stores files until they are deleted or reach their configured expiration.
- Code execution: runs in persistent containers, with data retained up to 30 days.